Choosing a paid Claude plan starts with who will use it. When an organization wants its team to work with Claude, the plans to review are Team and Enterprise. When a single consumer is subscribing on their own behalf, one paid option is the Ultra plan, formerly named Max 20x, which is aimed at individuals rather than teams.